July to September is what "Q1" means when a business closes its year on 30 June and asks Anthropic's Small Business plugin for that quarter. Phrases such as "FYTD," "year to date," "this quarter" and "last financial year" follow the business's own financial year, and the calendar year applies only if the owner says calendar. The dates are resolved a single time in each run and then reused. The plugin's currency and locale rule anchors all of these periods to the stored field `Financial year end`.